The Models API is the part of the Claude API that lets code look up a model's limits and capabilities. Claude Haiku 4.5, the legacy Haiku model whose Claude API ID is `claude-haiku-4-5-20251001`, can be queried this way, so an application can retrieve that information programmatically instead of having a person look it up.